**Q: Half my interviewees want more settings and the other half say the product is already too complicated. It's driving me a bit mad. How does Anthropic's product-management plugin suggest handling results that conflict like this?**

Its synthesize-research skill treats the conflict as useful. According to the skill, contradictions in the data are "interesting, not inconvenient," because they often reveal distinct user segments, meaning groups of users who differ from one another. Your two camps may be two such groups, perhaps differing in technical skill, usage frequency or primary use case. The skill says "often," so a split is a lead to check and does not prove that segments exist. Its workflow also has Claude note contradictions and surprises while grouping observations into themes.